Three geographic questions about an Anthropic Workspace can be answered in Terraform: which geos are permitted for inference, which geo applies when a request doesn't name one, and where the workspace's data is stored. The answers go in `allowed_inference_geos`, a list of strings, and in `default_inference_geo` and `workspace_geo`, which are single strings. None of the three is required. Together they form the `data_residency` block of the `anthropic_beta_workspace` resource in the `anthropics/anthropic` provider.